The mechanism wiring check verifies that an eval's score depends on the thing it is supposed to depend on, such as a tool, a memory store or an instruction file in a Claude API application. It has two steps. Disable the mechanism and confirm that the score drops. Then enable it and confirm in the transcripts that it engages. A score that barely moves either way means the eval is not measuring the lever you plan to pull.